**Nineteen on the Claude API, eighteen on Google Cloud**

Line up the Messages API models for the beta advisor tool, the feature that brings a stronger model's guidance to an executor mid-generation, and the Claude API shows 19 entries against 18 for Claude Models on Google Cloud (Anthropic managed). All 18 Google Cloud entries are shared with the Claude API, Claude Mythos 5, 5.1 and 5.2 among them. The extra entry, absent from the Google Cloud list, is Claude Mythos Preview.